Anthropic's "A guide to the anatomy of effective commerce agents," dated September 2, 2026, treats its placement rules as tied to the limits of models at the time. It observes that as models get smarter, they also handle longer context, more skills and more tools. The guide concludes that the limits behind "today's placement rules" loosen with each model generation.